# Questions and answers: effort, defaults and spend in Claude Enterprise

**What is effort?**
Effort is how much work a model puts into a response. A higher effort level consumes more tokens.

**Can an organization choose the effort level that members start with?**
Yes. Claude Enterprise lets you set a default effort level next to a default model, either for the whole organization or for a role. A setting that is in beta starts every new conversation on those defaults.

**Is there a hard upper limit, as opposed to a starting point?**
There is. At the organization level, each model can be given an effort cap that applies to every member. A custom role can't permit more effort on a model than the organization's cap for that model.

**Can a model be removed for everyone?**
Each model has an organization-wide on/off control. The exception is Haiku models, which are always available and can't be switched off.

**Does an organization default model stop members from choosing another one?**
No. Members can still change models within their own conversations, and the model they pick carries into their next conversation. Changing the organization default resets those individual selections.

**If members can switch, why does the default matter for cost?**
Most people run the model in front of them when they start a new task, so the default steers the bulk of the organization's spend. Costs differ because models use tokens differently, and routine work is usually most expensive on the most capable model.

**What limits the cost of a single interaction?**
A model restriction does. It caps what a group can spend per interaction, whereas a default determines where members begin.